**`error_max_budget_usd` and `Budget limit reached` (Claude Agent SDK)**

`error_max_budget_usd` is the result subtype that ends a turn reaching the spend cap, which is set with `maxBudgetUsd` in TypeScript or `max_budget_usd` in Python. The reported cost is at or above the cap. At that limit, Claude Code also refuses to spawn more subagents, returning `Budget limit reached`, and it stops background subagents that are still running. A query that stays under the cap ends with `success` and the estimated cost. This applies to TypeScript SDK v0.3.219 and Python SDK v0.2.127 and later.